# Comparison: the model name each cloud receives from self-hosted Claude Managed Agents

An agent on a self-hosted Claude Managed Agents server refers to its model by Claude API ID, such as `claude-opus-5-6` or `claude-haiku-4-5`. The server converts that ID for the configured provider, which means the agent definition needs no edits as long as the provider serves the model. The `inference.model_id_overrides` setting maps a Claude API ID to a different ID for the same model in your account.

**Amazon Bedrock.** The default behavior is to prepend `us.anthropic.`, which names a cross-region inference profile. `model_id_prefix` selects another family of profiles, and an override handles a single model:

```yaml
inference:
  provider: bedrock
  region: us-east-1
  model_id_prefix: global.anthropic.
  model_id_overrides:
    claude-opus-5-6: us.anthropic.claude-opus-5-6
```

**Claude Models on Google Cloud (Google managed).** Here `region` is mandatory: either `global` or a location of Google Cloud's Agent Platform that offers your models. Calls are made in, and billed to, the project in `project_id`.

```yaml
inference:
  provider: vertex
  region: global
  project_id: my-project
  model_id_overrides:
    claude-haiku-4-5: claude-haiku-4-5@20251001
```

**Microsoft Foundry.** Foundry addresses a deployment in each request, and the server uses the model ID as that deployment's name. A deployment named differently needs an override entry such as `claude-opus-5-6: team-a-opus`.

Two cautions apply to all three clouds. A model released after your server's version might have to be added to the server's settings. Some tools and agent settings also depend on the provider, so check feature support before you pick one.